Finding where suspect parts physically are takes more than one lookup. Parts in transit or at a customer show up in shipment records, read from the ERP if a connection exists, and they do not appear on the `inventory` tab. What the plant holds is read before that from the consolidated workbook: `inventory` gives on-hand quantity with one row per part per location, and `production_output` shows what is still at the machine. That workbook-first order is set by `ncr-writeup`, the nonconformance report skill in Anthropic's Claude for Manufacturing plugin.